**We're moving a self-hosted Claude Managed Agents file store from a local folder to Google Cloud, or maybe Azure. Which keys change?**

Each value of `files.store.backend` has its own keys, which apply only to that backend:

| Backend | Keys | What to supply |
| --- | --- | --- |
| `directory` | `files.store.directory.path` | The path of a directory that already exists |
| `gcs` | `files.store.gcs.bucket` | The bucket's name |
| `azure` | `files.store.azure.account` and `files.store.azure.container` | The storage account, and a container in that account |

For Google Cloud, set the backend to `gcs` and name the bucket. Azure takes two values, since the container belongs to a storage account. None of these keys has a default. Both cloud backends need `store.backend: postgres`, whereas `directory` is meant for servers on one host.